**Q: Our TypeScript team configures `betas` on Claude's refusal fallback middleware. I'm in Go and can't find the equivalent. What am I missing?**

A: Nothing is missing from your setup. The `betas` option of the client-side refusal fallback middleware (beta) is offered in five SDKs: Python, TypeScript, C#, Java and Ruby. Go and PHP don't have it, and both always send `fallback-credit-2026-07-01`.

That value is also the option's default in the five SDKs that expose it. The middleware adds the listed betas to every request it handles, so a TypeScript service that leaves `betas` alone sends `fallback-credit-2026-07-01` just as your Go service does. The two differ only if your colleagues changed the list. In Go and PHP there is no setting to change it.